**Add User or Group: entering the virtual machine group**

**Add User or Group** is where an administrator enters `NT VIRTUAL MACHINE\Virtual Machines` when granting **Log on as a service** so that Claude Desktop's virtual machine can start on Windows. Type the name in full and do not search for it. Make the edit in the Group Policy Management console on a Windows computer that has Hyper-V enabled, because a computer without Windows virtualization features enabled cannot resolve the name. Hyper-V is not required on the devices that run Claude Desktop.